**Where the fraud-review cookbook keeps its supporting code**

A tutorial notebook needs some code that readers study and some that it merely imports to get running. In Anthropic's cookbook "Fraud Review Agent with MongoDB Atlas and Claude Managed Agents", the second kind is kept out of the notebook. Configuration, database setup, fixture loading and similar boilerplate go in a separate package, and that package contains nothing beyond what the notebook imports rather than reads. Within the claude-cookbooks repository on GitHub, it is found at `managed_agents/mongodb_on_cma`.